**When my script changes Claude Tag through the API, who shows up as the actor in the Activity Feed?**

The actor is an `api_actor`, and it carries the ID of the Enterprise Admin API key that made the request. That ID starts with `apikey_`. If you want to know which key was behind a Claude Tag change, compare the `apikey_` ID on the event's actor with the IDs of your Enterprise Admin API keys. This describes events that come from the Claude Tag API, which is in beta and available to Claude Enterprise organizations only.